**`rate_limits.spend_limit` and gateway dollar amounts in Claude Code**

`rate_limits.spend_limit` in Claude Code's status line gained three fields in version 2.1.284: `used_usd`, `limit_usd` and `period`. That release also added dollar amounts to the Claude apps gateway spend limit as shown in `/usage` and the status line, for example "$271.40 / $500.00 spent this month". The dollar amounts appear on the condition that the gateway runs version 2.1.284 or later.